"Connect my ERP," writes the owner of a parts distributor, meaning the large system that runs her operations. The build-connector skill in Anthropic's Small Business plugin warns Claude against accepting that sentence as the requirement. Such a request has no definition of done, so it becomes a project, stalls, and leaves the owner concluding that the whole capability doesn't work. The skill has Claude ask what she would do with the connection first:

```
What would you do with it first? If it's "see open work orders in my morning
brief," that's buildable this afternoon. The whole system is a bigger
conversation.
```

From her answer, Claude starts with one endpoint that unblocks one thing, and the rest of the system is left for a bigger conversation.